SigV4 signing survives a migration from Amazon Bedrock to Claude Platform on AWS as a supported method, though the signing context is different. The other areas of change are the base URL, API format, model IDs, SDK client and package, streaming format, request headers, and region availability. The size of the job depends on your starting integration: `bedrock-mantle`, which serves the Messages API, or `bedrock-runtime`, which serves InvokeModel and Converse.